**A colleague told me Notion's External Agents were built on Claude Managed Agents. True?**

Yes, Notion used Claude Managed Agents to build External Agents. The pairing puts Claude's coding and file-editing strengths together with Notion, which serves as the place where teams collaborate.

A demo is part of Anthropic's on-demand webinar "How to ship and scale agents with Claude Managed Agents". Eric Liu, Product Manager at Notion, gives it after the hands-on portion, in which participants build an incident-investigator agent on Anthropic's Managed Agents platform. His demo covers how Notion used the platform to build External Agents.